**Risk register for a paid preserved-thinking replay**

*Scope.* A team plans to resend captured Opus 5.5 conversations to the Claude API's `/v1/messages` endpoint with `drop_block_probe.py`. The aim is to learn whether its harness edits earlier turns, which on a model with preserved thinking invalidates the `thinking` blocks that follow the edit.

**Risk 1: the bill is larger than expected.** Each replayed request is charged. The estimate is the request count multiplied by input size, priced at rates fetched on the day rather than remembered. The budget owner approves the whole measurement once, ahead of the first run, and `--max-requests` or `--max-conversations` keeps that first run small.

**Risk 2: long answers add cost.** The probe holds `max_tokens` to 16 unless told otherwise. Nothing is lost, since the match is decided ahead of any output token.

**Risk 3: the replay repeats real actions.** The application's tools are safe, because their results already sit in the saved messages and nothing executes them. Web search, code execution and MCP connectors run on the API side and would fire again if the model called them. The probe prevents any call, whether server-side or the harness's own, by putting `tool_choice` at `none` on each request that has tools declared.

**Risk 4: the money buys no information.** Diagnosis depends on who sends the replay. The key has to come from the organization that made the capture, and a dedicated key or workspace inside it is the best choice. With a key from a different organization the capture is not diagnosed, and the result is useless for judging the harness.

*Sign-off fields:* request count, input size, rate date, cap chosen, key's organization.